A PR manager notices that her automated review approved a press quote that had been quietly strengthened. Her first thought is to pay for a more capable model.

Changing the structure addresses this more directly. The Claude Cookbook fact-check example planted such a case: the draft said "the fastest-growing", while the article said "one of the fastest-growing online cycling retailers". A single rushed agent often glosses over that difference.

A Claude Code dynamic workflow, a script Claude writes to orchestrate subagents, gives each claim a dedicated verifier with nothing else in its context and then has a skeptic agent challenge confirmations. A mismatch is much harder to slip past that arrangement, and the precision comes from the workflow's design rather than a smarter model. In her prompt she asks for one verifier per claim, exact quoted lines, attention to subtle wording differences, and a skeptic stage.